Craft, the Claude Marketplace plugin for structured documents, tasks and a personal knowledge base, lists four document tools and a single folder tool. The document tools are named for listing, creating, moving and deleting, while the folder tool is named for listing. Here are the five identifiers, with the folder tool at the end:

```
documents_list
documents_create
documents_move
documents_delete
folders_list
```